The SQL statement below deletes the second database that a Kubernetes backup test of self-hosted Claude Managed Agents loads the backup into:

```sql
DROP DATABASE <database>_restored;
```

It can appear at two points. If the load gives an error, fix the cause, run the statement, and then repeat the steps that create the database and load the backup. When the test is done, run it as the database administrator to clean up.